**`self-hosted-files-2026-12-09`: one valid destination, sent call by call**

`self-hosted-files-2026-12-09` has exactly one valid recipient, your self-hosted Claude Managed Agents server, where it enables requests to the preview Files API. The hosted Claude service refuses it. With the SDK, the beta travels with each call and is not set once on the client. A Python SDK call therefore carries it in its own `betas` argument:

```python
betas = ["managed-agents-2026-04-01", "self-hosted-files-2026-12-09"]
client.beta.files.list(scope_id=session_id, betas=betas)
```